A model working in Claude Code learns the signed-in account's email address from its context, where the address identifies the user, and it can come across git's address in tool output. Neither is meant to leave the machine as the identity of a client making a request. Guarding against that falls to the privacy mod, a plugin built on a hooks module and kept under `mods/privacy` in anthropics/claude-code. The same mod reports who reads the account's address through `$.session.identity()`.